A long conversation or computer use session can accumulate more than 20 images even if each new turn adds just one. Pictures resent as history are tallied, and so are screenshots placed inside `tool_result` content. On Claude Models on Google Cloud (Google managed) and Amazon Bedrock, PDFs and other document blocks join the tally. This total is what the Claude API compares with its 20-image threshold, beyond which a stricter dimension limit governs each image.